**My Ruby app builds some text at runtime and I'd like to upload it to Claude as a file. Do I need to write a temp file first?**

No temp file is needed. The Claude Files API accepts content that is already in memory. In the Anthropic Ruby SDK, wrap the content in `Anthropic::FilePart`, give it a `filename` and a `content_type`, and pass that as the `file:` argument:

```ruby
file = client.files.upload(
  file: Anthropic::FilePart.new(content, filename: "notes.txt", content_type: "text/plain")
)
```

Here `content` is the variable that holds your text, and `"notes.txt"` is the name the upload carries. The returned `file.id` identifies the upload for use as `file_id` in a message. This uses `client.files`, which needs SDK 1.64.0 or later and no beta header.